Spending fewer tokens on old screenshots and staying under the Claude API's image count and request size limits are separate problems in a computer use agent. One technique addresses only the first: it reduces token use and leaves thinking valid, yet the screenshots it clears continue to count against both limits. That technique is tool result clearing, and it cannot alone keep a long-running computer use loop within the request limits.